**Troubleshooting: search result blocks in the Anthropic Go SDK**

A `search_result` block carries text that your application retrieved into a Claude API request. The three problems below concern building that block in Go with `github.com/anthropics/anthropic-sdk-go/v2` and reading the reply.

*Symptom: the code does not compile where the retrieved text is assigned.* The `Content` field of `anthropic.SearchResultBlockParam` is a slice of text blocks, so a plain string has the wrong type. Wrap the text in `[]anthropic.TextBlockParam`:

```go
// Wrong type
Content: "Send the API key in the Authorization header.",

// Correct
Content: []anthropic.TextBlockParam{{Text: "Send the API key in the Authorization header."}},
```

*Symptom: `anthropic.NewUserMessage` does not accept the search result struct.* The block is passed as a union value, which is a wrapper struct whose `Of...` field selects the kind of block. Put a pointer to the struct in the `OfSearchResult` field of `anthropic.ContentBlockParamUnion`, and keep the `&`:

```go
block := anthropic.ContentBlockParamUnion{OfSearchResult: &anthropic.SearchResultBlockParam{
    Source:    "https://docs.example.com/auth",
    Title:     "Authentication",
    Content:   []anthropic.TextBlockParam{{Text: "Send the API key in the Authorization header."}},
    Citations: anthropic.CitationsConfigParam{Enabled: anthropic.Bool(true)},
}}
```

*Symptom: an answer arrives, but the application displays no citations.* Check the request first and the response handling second. On the request side, citations are switched on by the last field shown above: `Citations` must hold `anthropic.CitationsConfigParam{Enabled: anthropic.Bool(true)}` on the search result block itself. The value is written with the `anthropic.Bool` helper. On the response side, the cited text is attached to the individual text blocks. Every `anthropic.TextBlock` in `response.Content` has its own `Citations` field, and a loop that prints only `Text` never reads it:

```go
for _, block := range response.Content {
    switch variant := block.AsAny().(type) {
    case anthropic.TextBlock:
        fmt.Println(variant.Text)
        fmt.Println(variant.Citations)
    }
}
```

The name `Citations` therefore appears twice, once as a setting on the request block and once as the result on each response text block.